**Q: With both computer and browser use declared, my router sends every `screenshot` call to the desktop handler. How do I tell them apart?**

Route on two fields, `toolset_name` and `name`. On the Claude Messages API, a call to a client toolset member arrives as a `tool_use` block in which `name` is the member name and `toolset_name` is `computer` or `browser`. The `input` holds that member's parameters and has no `action` field.

The name alone is ambiguous: `computer_toolset_20260801` and `browser_toolset_20260801` share names such as `screenshot`, and one of your custom tools might also match a member's name. In Python, with the block as a dictionary and your own handler table:

```python
key = (block.get("toolset_name"), block["name"])
result = handlers[key](block["input"])
```